# Troubleshooting checklist: Claude apps gateway on AWS

These checks apply to Anthropic's AWS example of Claude apps gateway, the private endpoint through which Claude Code reaches Amazon Bedrock. The example is a working reference and not a supported production deployment.

**Email or groups are absent after Okta sign-in.** Okta's org authorization server issues a thin id_token that omits both. Confirm that the `oidc` block of `gateway.yaml` lets the gateway fill them from `/userinfo` and that it requests groups:

```yaml
  userinfo_fallback: true
  scopes: [openid, profile, email, offline_access, groups]
```

Okta emits groups only when two conditions hold: the `groups` scope is requested, and the app's groups claim filter allows them.

**The RDS certificate is not trusted.** A connection string with `sslmode=verify-full` needs the AWS RDS certificate bundle in the image. Because AWS rotates the bundle, fetch `https://truststore.pki.rds.amazonaws.com/global/global-bundle.pem` as `rds-global-bundle.pem` for each build. Check a custom Dockerfile for these lines:

```dockerfile
COPY rds-global-bundle.pem /etc/claude/rds-global-bundle.pem
ENV NODE_EXTRA_CA_CERTS=/etc/claude/rds-global-bundle.pem
```

**Image and task architecture disagree.** The example pairs the `linux-x64` glibc binary at `./claude` with `docker build --platform=linux/amd64`, and the ECS task definition must run that platform. Fargate on ARM64 (Graviton) changes three things together: the `linux-arm64` binary, a `linux/arm64` build, and `cpuArchitecture` set to `ARM64`.

**The health check fails during an RDS failover.** Beside `postgres_url`, the `store` block accepts an optional setting that keeps the gateway passing through the failover. The example ships it commented out, so uncomment it:

```yaml
store:
  postgres_url: ${GATEWAY_POSTGRES_URL}
  readiness_grace_seconds: 300
```